**Learning outcomes of AI Fluency for Scientists**

AI Fluency for Scientists (beta), a Claude Academy course, sets out three abilities that learners should have by the end. They can get help analyzing sensitive data without sharing that data. They can ask for answers that are checkable, with the code, assumptions and sources shown. They can also hand off a whole workflow and test whether the result deserves their trust.